**Two Google Cloud entries with nearly the same name. Does it matter which one I pick?**

*I keep seeing "Anthropic managed" and "Google managed" after Claude Models on Google Cloud. For feeding Claude our own search results, are they interchangeable?*

That depends on the API you build on. For the Messages API they match: both offer `search_result` blocks, which carry your text with a source and title for citation, on all models. The difference shows up with Managed Agents. Claude Models on Google Cloud (Anthropic managed) lists search results for both the Messages API and Managed Agents, while Claude Models on Google Cloud (Google managed) lists them for the Messages API alone. If your design has a Managed Agents tool returning `search_result` blocks, the Anthropic managed offering is the one that lists it.